# Questions and Answers: Data in the Common Room Plugin

**What are the plugin's answers based on?**
The Common Room plugin gives Claude ten skills for common sales rep workflows through a connection to Common Room's MCP server. Its README states that all output is grounded in Common Room signal data, namely product signals (1st-party), community signals (2nd-party), intent signals (3rd-party), and research from RoomieAI and Spark.

**What does a lookup on one person return?**
Given an email address, or a name plus a company, the `contact-research` skill returns identity, CRM fields, scores, website visits, activity history, Spark analyses and conversation starters. Someone not yet in Common Room is searched for by name and company in Prospector, one of Common Room's data sources.

**Where does contact data come from?**
The README names two origins. One is the set of tools a workspace connects to Common Room (CRM, product, community, website), whose data Common Room processes on the company's behalf under its agreement with that company. The other is Common Room's enrichment and Prospector data. For this second group, the stated basis is Common Room's legitimate interests in providing business contact data, whether drawn from licensed vendor datasets or publicly available sources.

**Can a person have their data removed?**
Per the README, individuals in Common Room's enrichment database have the right to request deletion from it under applicable privacy laws. They can ask to opt out of the sale of their data with the Zoom Common Room data subject rights request form at zoom.us/dsar-form. In California, the state's Delete Request and Opt-Out Platform (DROP) accepts a single deletion request that covers all registered companies, Common Room included.